Before each new presentation, a museum's exhibitions coordinator retypes the same hex colors and typeface names for Claude, copying them from a note on her desktop. She would rather record the look once.

Claude Desktop on 3P, the third-party deployment that her museum manages, supports this through design systems: users capture colors, fonts, and components once, and Claude applies them to new decks and designs. The administrator allows it with the boolean key `artifactsDesignSystemsEnabled`, labeled "Allow design systems" and available since version 19.9903.0. The key has no effect until Artifacts is on along with Design, Slides, or both. For her presentations, that means:

```json
{
  "artifactsEnabled": true,
  "artifactsSlidesEnabled": true,
  "artifactsDesignSystemsEnabled": true
}
```

Adding `artifactsDesignEnabled` would let her make new designs as well as decks.